The output format of the algorithmic-art skill, part of Anthropic's anthropics/skills GitHub repository, lists two deliverables. First comes an Algorithmic Philosophy, written as markdown or text, which explains the generative aesthetic of the piece. Second is a single HTML artifact containing self-contained interactive generative art. The skill tells Claude to build that artifact from the bundled template `templates/viewer.html` and not from scratch.